**Show me Python before and after for per-user cost on Claude Enterprise. Bonus if the new one splits by product.**

The legacy Claude Enterprise call, with the Anthropic Python SDK:

```python
client = anthropic.Anthropic()

rows = client.beta.organization.analytics.user_cost_report.list(
    starting_at="2026-09-01T00:00:00Z",
    ending_at="2026-10-01T00:00:00Z",
    limit=100,
)

for row in rows:
    if row.actor.type == "user_actor":
        print(f"{row.actor.user_id}: {row.amount}")
```

Its replacement in the Usage and Cost Analytics API (beta), with the product split:

```python
client = anthropic.Anthropic()

rows = client.beta.organization.analytics.cost.list(
    starting_at="2026-09-01T00:00:00Z",
    ending_at="2026-10-01T00:00:00Z",
    actor_types=["user_actor"],
    group_by=["actor", "product"],
    limit=100,
)

for row in rows:
    actor = row.group.actor
    if actor is not None and actor.type == "user_actor":
        print(f"{actor.user_id} {row.group.product}: {row.cost.amount}")
```

Dimensions moved under `row.group` and the amount moved to `row.cost.amount`. `actor_types=["user_actor"]` limits the results to users, and the `if` line confirms the actor is a user before reading `user_id`. The SDK sends the beta header and fetches further pages as you iterate.